**When `axt-verify events FILE` gives up waiting on a proof, what decides between exit 1 and exit 3?**

Checkpoint coverage decides. A checkpoint is the signed statement committing to every entry so far in the Access Transparency transparency log (beta). If the latest checkpoint already covered the event's index when the check began, and no inclusion proof is served before the wait ends, the exit status is `1`, a verification failure. If no published checkpoint covered the index within the wait of up to a minute, the event is reported as not yet covered and the status is `3`, so run it again later. Should the same event be not yet covered on two runs at least a day apart, escalate it as you would status `1`.